For an inventory of the groups in a Claude Enterprise, one Admin API call covers both directly created groups and those the identity provider manages (`scim`). Use an Enterprise Admin API key holding `read:rbac_groups`. Python SDK users should note the `beta` segment in the method path:

```python
groups = client.beta.organization.rbac_groups.list(limit=20)
```

Over HTTP, the same listing comes from `GET /v1/organizations/rbac_groups`.